**`pdftotext -bbox-layout`**

`pdftotext -bbox-layout` is the fastest option for plain text extraction from a PDF, according to the performance tips in the pdf skill reference of the research agent in Anthropic's claude-agent-sdk-demos repository. The same list names two other tools. It recommends pdfplumber when the target is structured data and tables, and it advises avoiding `pypdf.extract_text()` for very large documents.